Because a prepared key policy already covers both administration by your AWS account and the access Claude Platform on AWS requires, nobody has to be picked by hand when creating a KMS key for CMEK (customer-managed encryption keys). Administrators, key users and **Other AWS accounts** are all left blank in the AWS KMS console wizard. Your policy goes in afterward, overwriting the whole existing text instead of being merged into it. That replacement happens at the wizard step named Edit key policy.